The Tunnels API reference for the Claude platform documents ten endpoints in two groups. The tunnel group has six: Create Tunnel, Get Tunnel, List Tunnels, Archive Tunnel, Reveal Tunnel Token and Rotate Tunnel Token. The certificate group has four: Create Tunnel Certificate, Get Tunnel Certificate, List Tunnel Certificates and Archive Tunnel Certificate. All ten are in research preview, may change without a deprecation period, and require this header:

```
anthropic-beta: mcp-tunnels-2026-06-22
```